**Q: SCIM shop here. How do I make sure the right groups get seats when Claude Enterprise moves to usage-based seats?**

Check the Enable group mapping table. Every group that needs seats under the new consumption model, in which a single Claude Enterprise seat replaces Standard and Premium, must be listed in that table. You can find it at Organization settings → Organization and access → User provisioning → SCIM directory sync. Compare the table against the groups you expect to have seats and make sure none is missing. After the seats flip, also confirm that group assignments reference the new seat type.